**Q: If I ask the SEO Optimize Listing for Etsy plugin to audit my listing, it's going to rewrite the whole thing, isn't it?**

Not with the skill meant for audits. In SEO Optimize Listing for Etsy, a Claude marketplace plugin, the `check-listing-seo` skill looks at the SEO (search engine optimization) of one Etsy listing and tells you what to fix first and why. It does this without rewriting the listing. The skill is intended for when a seller asks to check, audit, score or review a listing, or asks why a listing is not being found. Rewriting belongs to other skills in the plugin, such as `improve-description` and `write-title-and-tags`.